Letting Claude operate a real browser from Python code is the job of the browser toolset in the Anthropic Python SDK. The way to use it is to write a subclass of an abstract class that the SDK provides, either `BetaAbstractBrowserToolset20260801` or its async twin. One error-handling limit applies to this toolset. A tool reports an error to the model by raising `ToolError`, and when that error comes from a browser toolset, only its text blocks reach the model, so an image placed in the error is not sent.